**Worked example: following one account through sign-in, refresh and revocation**

A reading-list app uses signing in with Claude, which is a Beta Service, and requests `openid`, `email` and `offline_access`.

Mara signs in. Her ID token has `email` set to `mara@example.com` and `email_verified` set to `true`. The app stores both the address and the fact that the claim was present, as it does at each sign-in.

Later the app refreshes with `openid` and `email` among the scopes. The new ID token holds the account's current address, still `mara@example.com`, and lacks `email_verified`. The app draws no conclusion from the missing claim, because on a refreshed token the gap doesn't reveal verification status. The address matches the stored one, so the app keeps treating it as verified. Had her sign-in token lacked the claim, the matching address would have stayed unverified.

A subsequent refresh returns `mara.k@example.com`. This address differs from the stored one, so the app marks it unverified.

Weeks later, a refresh fails with `invalid_grant`, which indicates a refresh token that has expired or become invalid. The app signs Mara in again and records her address and verification status afresh.

Suppose that this new sign-in leaves out `offline_access`. It then makes no sign-in connection, the link between person and app that the scope creates. When the app sends the new access token as `token` in a revocation request, only that token ends, and `revoked_connection_ids` comes back empty.